A hobbyist named Jamal is building a small weather assistant and hand-crafting HTTP requests to a Model Context Protocol (MCP) server. He wants to see one complete tool call so he can copy its shape.

Under MCP proposal SEP-2243, created 2026-02-04, a Streamable HTTP call to the `get_weather` tool repeats the method in `Mcp-Method` and the tool name in `Mcp-Name`:

```http
POST /mcp HTTP/1.1
Content-Type: application/json
Mcp-Session-Id: 1f3a4b5c-6d7e-8f9a-0b1c-2d3e4f5a6b7c
Mcp-Method: tools/call
Mcp-Name: get_weather

{"jsonrpc":"2.0","id":1,"method":"tools/call","params":{"name":"get_weather","arguments":{"location":"Seattle, WA"}}}
```

Jamal substitutes his own session ID. The two MCP headers must match `method` and `params.name` in the body, because servers that process the body reject mismatches. SEP-2243 is a Final historical record, so he should check the current MCP specification as well.